**Getting a secret onto devices when the console can't hold it**

Claude Desktop 3P sometimes needs a credential, yet the Enterprise Admin Console has no field for API keys, bearer tokens, or passwords. The solution is a program on each device that supplies the secret, with only its full path entered in the matching console field. It belongs in a folder that only administrators can modify, and every device needs a copy. For Windows devices that folder sits under `C:\Program Files`, and the path carries its drive letter, such as `C:\Program Files\Corp\cred-helper.cmd`. This program is called a helper script.